# Troubleshooting region settings in Google-managed data controls

These checks apply to the Claude API's beta endpoint `POST /v1/user_profiles/{user_profile_id}/providers/google/data_controls`. It sets a user profile's encryption keys (the `cmek` control) and storage buckets (the `storage` control) per region for Claude on Google Cloud's Agent Platform.

**A key or bucket was set under the wrong region code.** A request's region comes from the Google endpoint it is sent to. The US multi-region endpoint and any location named `us-...` belong to `us`. The EU multi-region endpoint and any location named `europe-...` belong to `eu`. The `asia-southeast1` regional endpoint is `sg`.

**Traffic uses the global endpoint, but only `us` is configured.** The global endpoint has its own code, `global`, which applies wherever Google serves the request. Set the key or bucket under `global`.

**A region's key is still there after you left it out.** Omission preserves a setting. To remove a key, send the region with `null` in `external_key_ids`:

```json
{"cmek": {"type": "enabled", "external_key_ids": {"eu": null}}}
```

The `buckets` map inside an enabled `storage` control behaves the same way: an object with `project_number` and `bucket_name` sets a bucket, `null` removes it, and a missing region is unchanged.

**You are about to remove the last key or bucket.** An enabled `cmek` control needs a key (`ekey_...`) in at least one region, and an enabled `storage` control needs a bucket in at least one region.

**The same bucket is listed under `us` and `eu`.** One bucket can serve only one region, so give each region its own.

**An unfamiliar region code appears.** Anthropic may add regions beyond `us`, `eu`, `sg` and `global`.